An administrator preparing company-wide Claude Code settings wrote a visibility rule for `checkup`, the name she has always used. A reviewer points out that the skill is really `/doctor` and asks whether the rule will do anything.

It will. `skillOverrides` maps skill names to visibility values, and `checkup` is an alias, an alternate name, for the bundled `/doctor` skill. In managed settings and in files passed with `--settings`, a key on a bundled skill's alias also applies to the skill. Her `managed-settings.json` can contain:

```json
{
  "skillOverrides": {
    "checkup": "user-invocable-only"
  }
}
```

The value `"user-invocable-only"` means that Claude doesn't see the skill while people can still type it. She should rely on the alias behavior only in those two places, managed settings and `--settings` files.